**Tool Reference: What the Clerq MCP Plugin Exposes**

The Clerq MCP plugin, listed in the Claude marketplace on claude.com, is presented there as a provider of AI-powered, semantic patent retrieval and analysis for workflows driven by LLMs (large language models). It comes with five tools, which its listing names in alphabetical order:

```
find_similar_patents
get_patentability_triage
get_patents
natural_language_patent_search
start_patentability_triage
```

*Reading the names.* Sorted by their wording, the tool names fall into two groups.

| Group | Tool names |
|---|---|
| Names containing "patentability_triage" | `start_patentability_triage`, `get_patentability_triage` |
| Remaining names | `find_similar_patents`, `get_patents`, `natural_language_patent_search` |

Two of the five names begin with `get_`, one begins with `find_`, one begins with `start_`, and one begins with `natural_language_`.

*Query types.* Patent searches through the Clerq MCP take one of two forms of query. The first is natural language, where the user describes what is wanted in plain words. The second is patent numbers, where the number itself serves as the query.

*Reach.* Clerq's patent corpus, the body of patents that Clerq holds, is reported in the plugin's listing as covering over 169M patents across over 60 patent jurisdictions.

*Where to find it.* The plugin's page is at `https://claude.com/marketplace/plugins/clerq-mcp`, and it carries an "Add to Claude" link that opens in a new tab.